**Approval arrived. Can we send production traffic now?**

*Anthropic just approved our whole-application user profile for Enterprise Frontier Safeguards, and the team is eager to launch on Claude Platform this afternoon. Is there anything left between approval and go-live?*

One check remains. Send test requests first, then look in your bucket and confirm that new objects appear. The timing is specific: the tests come after the user profile is approved and before real traffic. Send them the way that every request on this path is sent, through the workspace with Enterprise Frontier Safeguards (EFS) turned on and with the approved profile's ID in the `anthropic-user-profile-id` header. The bucket to inspect is the one that you hold, which is the only bucket this profile may be used with.